**Which files define the borrowed parts of an ELA lesson**

To lay out an observation template for an English language arts lesson, Claude is told to match the math layout found in `references/math.md`. To format target words, anticipated misconceptions and look-fors (the specific student behaviors a teacher watches for), it is told to use the schema in `references/lesson-json.md`. In Anthropic's `k12-lesson-plan-creation` skill, the `lesson.json` keys governed by that schema are:

```
shared.vocabulary
shared.misconceptions
shared.look_fors
```